Logging in with `ant auth login` is enough for the Anthropic Terraform provider to find a Claude API credential at a terminal. Every login turns its profile into the active profile, so there is no variable to set. The exception is a variable that comes earlier in the credential lookup order, the sequence in which the provider searches for a credential. `ANTHROPIC_API_KEY` is one such variable: it wins over a login and must be unset.

```bash
unset ANTHROPIC_API_KEY
ant auth login
```